The retry cap around a streaming `client.beta.messages.toolRunner` (beta, Claude TypeScript SDK) should count consecutive failures, not total failures. An `attempt` counter does this when it is reset to 0 each time a turn's `finalMessage()` succeeds. The catch block rethrows once `attempt >= 2` and otherwise builds a new runner to re-issue the turn.

```typescript
for (let attempt = 0; ; attempt++) {
  try {
    for await (const messageStream of runner) {
      await messageStream.finalMessage();
      attempt = 0;
    }
    break;
  } catch (err) {
    if (err instanceof Anthropic.APIError || attempt >= 2) throw err;
    runner = client.beta.messages.toolRunner({ ...runner.params });
  }
}
```